An inherited cron job at an airline group reads from every organization under the parent organization with a single credential made in claude.ai. Its new maintainer has learned that keys created there cover one organization, and she worries that the job is about to lose its reach.

The job can stay as it is. Existing Admin API keys from claude.ai or the Claude Console that work across all organizations under a parent organization keep that access.

The rule is different for new keys. A key created in claude.ai is for its own organization only. When she replaces the old credential, a cross-organization key requires the parent organization to be enrolled in Centralized Management and to include a Claude Enterprise organization; it is created at https://admin.claude.com/api-keys. Without those conditions, the replacement is one key in each organization.